The prototype of a drone-photo stitching agent calls the Claude API and runs its commands on an office workstation. Production will use Claude Platform on AWS, and the developer fears that local execution won't carry over.

Both platforms offer self-hosted sandboxes through the Managed Agents API, with beta status for all models and the required `managed-agents-2026-04-01` header. An environment worker, a process on your infrastructure, claims queued sessions and runs their tool calls.

Worker authentication is what changes. Environment keys generated in the Claude Console don't work on Claude Platform on AWS. There, the worker uses AWS IAM (SigV4) or an API key generated in the AWS Console. Attach the `AnthropicSelfHostedEnvironmentAccess` managed policy to the worker's IAM principal, and grant `sts:GetWebIdentityToken` and `sts:TagGetWebIdentityToken` in a policy of your own.